The Pipedrive connector for Claude lists 13 retrieval tools for reading data from the Pipedrive CRM (customer relationship management system), each named with the prefix `get`. They are `getActivities`, `getActivity`, `getDeal`, `getDeals`, `getLeadConversionStatus`, `getNote`, `getNotes`, `getOrganization`, `getOrganizations`, `getPerson`, `getPersons`, `getStage` and `getStages`. Twelve of them form singular and plural pairs, and `getLeadConversionStatus` stands alone.